**The missing `.env` file in a Mercurial checkout**

Tomasz maintains a web service stored in Mercurial. He set up a `WorktreeCreate` hook so that Claude Code can make an isolated working directory, called a worktree, with Mercurial commands. Every new session started with `claude --worktree` fails to launch the app, because the local `.env` file isn't there. He had listed it in `.worktreeinclude`, the file that carries gitignored files such as `.env` into new worktrees, and he expected it to be copied.

The hook is the reason. A configured `WorktreeCreate` hook replaces Claude Code's default git behavior, and as a result `.worktreeinclude` is not processed when `--worktree` is used.

The fix belongs in the hook script. After the step that creates the directory, Tomasz adds commands that copy `.env` and any other local configuration files into it. The script still has to print the created directory's path so Claude Code can work there.